**Before launch I'm auditing what our Claude Managed Agents (beta) agent is allowed to do. The `multiagent` field uses the `multiagent_20261001` type and we configured nothing else. Which capabilities came along unasked?**

Three are enabled by default on that type:

- `workflows`: dynamic workflows, meaning the agent can start workflow runs.
- `subagents`: delegation to other agents within the session.
- `subagents.inline_agents`: delegation to agents that the agent defines itself.

The third one matters if you expect delegation to stay within a roster of agents you picked. Setting `subagents.inline_agents` to `{"type": "disabled"}` keeps the roster and stops self-defined agents, while `subagents: {"type": "disabled"}` turns the roster off as well. For workflows, `workflows: {"type": "disabled"}` switches them off. If they stay on, disable `inline_agents` under `workflows` too and list the workers in `workflows.predefined_agents`.